Marcus owns a small accounting practice on Claude's Team plan. He has been keeping old zip files of the firm's bookkeeping plugin in a folder and opening them side by side to work out which one his staff are using and how they differ.

Claude's **Organization settings** already track this for plugins and skills the organization uploaded or syncs. On the **Inventory** tab of **Plugins & skills**, or on the **Plugins** page, Marcus opens the menu at the end of the item's row and selects **Version history**. That takes him straight from the table to the list of versions. The one marked **Current** is the version members get now. To see what changed between an older version and that one, he opens the older version's menu and selects **Compare with current**. The same controls serve Enterprise organizations.